**The objects and services of the Zoom Contact Center SDK for iOS**

Anthropic's `anthropics/knowledge-work-plugins` GitHub repository includes a partner-built Zoom plugin, a Claude plugin for planning, building and debugging Zoom integrations. One of its skills, `contact-center/ios`, is stored at `partner-built/zoom-plugin/skills/contact-center/ios/SKILL.md` and deals with the Zoom Contact Center SDK for iOS. Its stated scope is native iOS chat, video, ZVA and scheduled callback integrations, together with app lifecycle bridging, the rejoin flow and callback handling.

The skill summarizes the SDK's surface in four parts. The manager is `ZoomCCInterface.sharedInstance()`. The context is represented by the type `ZoomCCContext`, and items are represented by `ZoomCCItem`. The fourth part is a set of four services, whose names line up with the four kinds of integration in the skill's scope:

| Kind of integration | Service |
|---|---|
| Chat | `chatService` |
| ZVA | `zvaService` |
| Video | `videoService` |
| Scheduled callback | `scheduledCallbackService` |

Two of the rules that the skill calls "hard guardrails" govern how these pieces are put to use. The first is about order: `ZoomCCContext` must be set before any channel operation takes place. The second is about method: channels should be set up with item-based initialization, and `ZoomCCItem` is the SDK's item type. An app that follows the skill therefore sets its context first and initializes its channels from items afterward.